**We use Claude Platform on AWS. Do I retrieve a Managed Agent the same way as on api.anthropic.com, with an Anthropic API key as a bearer token?**

The documented call is different. On Claude Platform on AWS, the beta Get Agent request goes to a host that includes your AWS region and is signed with SigV4, using AWS credentials:

```bash
curl https://aws-external-anthropic.$AWS_REGION.api.aws/v1/agents/$AGENT_ID \
    -H 'anthropic-version: 2026-10-21' \
    -H 'anthropic-beta: managed-agents-2026-04-01' \
    --aws-sigv4 "aws:amz:$AWS_REGION:aws-external-anthropic" \
    --user "$AWS_ACCESS_KEY_ID:$AWS_SECRET_ACCESS_KEY" \
    -H "x-amz-security-token: $AWS_SESSION_TOKEN" \
    -H "anthropic-workspace-id: $ANTHROPIC_AWS_WORKSPACE_ID"
```

The `--aws-sigv4` and `--user` options handle signing. Two headers are added beyond the version and beta ones: `x-amz-security-token` carries the session token, and `anthropic-workspace-id` carries the workspace ID. The path, `/v1/agents/$AGENT_ID`, matches the Claude API.